From São Paulo (`sa-east-1`), Calgary (`ca-west-1`), or Cape Town (`af-south-1`), Messages API requests to Claude in Amazon Bedrock have no US, EU, JP, AU, or In-region only option. The same holds for UAE (`me-central-1`), Tel Aviv (`il-central-1`), Jakarta (`ap-southeast-3`), Singapore (`ap-southeast-1`), Hyderabad (`ap-south-2`), Mumbai (`ap-south-1`), and Seoul (`ap-northeast-2`). Each of these regions offers one endpoint type, the global endpoint.